**Where should credentials and MCP servers go on a Ruby SDK message thread: at creation, or on each call?**

Set them when you create the thread or runner if you use a tool runner or might resume a stopped reply by hand. Message threads are the Anthropic Ruby SDK's beta feature for keeping a conversation on the server, and a resume is the request that continues an unfinished reply.

The reason is how a resume behaves. It reuses the params and `extra_headers` of the call that stopped, credentials included, and does so for that one request only.

If you do use per-call values, pass them again in these cases: after any failed call, after a broken stream, when you pass a token, and when you disable resumption.